Technical understanding, ease of implementation and ethics were the three considerations that decided which AI model would power the interviews at recruiting company micro1. Anthropic's case study says micro1 compared multiple models and found that Claude showed a superior grasp of technical concepts, was straightforward to implement, and rested on an ethical foundation matching micro1's values. On those grounds micro1 chose Claude.